Business hours, a phone number, a list of products and a company description are static material that a Claude support chatbot needs in its prompt. Anthropic's Python car insurance example keeps such text in `config.py` as string constants with the content enclosed in `<static_context>` tags, and repeats the pattern per product. A shortened product block looks like this:

```python
STATIC_CAR_INSURANCE = """
<static_context>
Optional coverages include:
- Rental car reimbursement
- Roadside assistance
- New car replacement
</static_context>
"""
```

`STATIC_ELECTRIC_CAR_INSURANCE` does the same for electric vehicles, and the general company details live in `STATIC_GREETINGS_AND_GENERAL`.